**Decide on collaboration and data sharing first**

The time to settle what data an AI may see is before any of your work reaches it, and the same goes for planning how the two of you will collaborate. The result is a personal set of sharing rules that state what you are comfortable passing along. This advice comes from Claude Academy's AI Fluency for Scientists (beta), where it opens the course under the title "Lay the groundwork."